**Where a server key ends up when the host is wrong**

A credential travels to whichever host the URL names. For an operator of a self-hosted Claude Managed Agents server, running a documented example against `https://api.anthropic.com` therefore hands Anthropic the server's key or the operator's token. The fix is to aim every such request at your own server by starting its URL with `$ANTHROPIC_BASE_URL`, as in `$ANTHROPIC_BASE_URL/v1/agents/agent_local_011CYm1BLqPXpQRk5khsSXrs/unpause`.